Thinking tokens realized per case do two jobs in a Claude cost walk, the search over model and effort combinations for a cheaper configuration. As telemetry, they sit beside output tokens and tool rounds per case as an honest signal from a single eval run, whereas small score deltas from that run are not one. As a diagnostic, they reveal whether raising effort did anything for a given model family: an unchanged count after a step up means that the effort dial is dead for that family.